**Does BM25 look for my whole question as one string?**

No. BM25 (Best Match 25), the lexical search algorithm often used in RAG pipelines, starts by tokenizing the query, which means breaking the user's question into individual terms. The Claude Academy course "Building with the Claude API" illustrates this with the query "a INC-2023-Q4-011", which becomes:

```
["a", "INC-2023-Q4-011"]
```

In that example the incident ID stays together as a single term. The later steps work on these separate terms: BM25 counts how often each one appears across your documents, weights the rarer ones more heavily, and returns the documents with more instances of the higher-weighted terms.